**Does `cma-server` execute the agent's shell commands? I figured the server process did everything.**

It never does. In self-hosted Claude Managed Agents, the server, `cma-server`, has these jobs: it serves the API, runs the agent loop, and stores agents, sessions and the history of each session. Whenever the agent needs the model, the server also calls your inference provider, which is the Claude API by default.

An agent's shell and file tools belong to workers, separate programs that take work from the server and run those tools in your sandboxes. When an agent needs to run a command or edit a file with those tools, a worker carries it out.